**What `install-cli` tells Claude to do**

The `install-cli` skill of the Claude Security plugin for Claude Code writes the `claude-security` command to `~/.local/bin`. To do that, it instructs Claude to run the following as one Bash command:

```bash
python3 "${CLAUDE_PLUGIN_ROOT}/scripts/cli.py" --install
```

Claude is then to show the output as printed and do nothing else. The skill also covers the case where Claude Code does not allow the call: Claude is told to say so, and to say that nothing was installed.